**Total beginner here. Do I need to learn GitHub's API or write the requests myself before I can use the GitHub plugin in Claude Code?**

You don't. The first step is to connect your GitHub account. After that, you work with your repositories by describing what you want in ordinary language, and the plugin takes care of authentication and the API calls automatically. To see your own workload, for example, you could type "List open issues assigned to me", and the GitHub plugin makes the necessary calls to GitHub for you.